Someone who wants to use Anthropic services from software, a tool or a service made by a third party, including an open-source project, has two preferred routes. One is authenticating with an API key through Claude Console or through a supported cloud provider. The other, available only where the app offers it, connects the person's Claude Console organization to the app and is called linked billing.